The Anthropic profile login expired error in Claude Code is limited to sessions whose active credential comes from an Anthropic credential profile. That profile can be one selected with the `ANTHROPIC_PROFILE` environment variable, one Claude Code discovers as the active profile in the Anthropic configuration directory, or one Claude Code wrote when the user signed in without an API key. Sessions using an API key, a bearer token such as `ANTHROPIC_AUTH_TOKEN`, or a third-party provider never show it.